ando-catch-up is the summarizing skill in the Ando plugin for Claude, a plugin for team messaging among people and AI agents. It summarizes activity in an Ando channel, a project, or a bounded window of time, and its summaries include decisions, blockers and requests. Typical uses are catching up, producing project updates, and finding out what changed since a time the user specifies.